A grocery price-checking agent issues several browser actions in one turn: a click that opens a tab, a tab listing, then a tab switch. Your first instinct is to run them all and attach one tab summary to the last result.

The browser use tool (`browser_toolset_20260801`) expects the report elsewhere. In a batch, the `browser_state` block (your application's inventory of open tabs and side effects) belongs on the result of the call during which the change occurred. Here the click's result carries the block with its `tab_opened` entry.

Every successful tab-management result, meaning `new_tab`, `switch_tab`, `close_tab` or `list_tabs`, also gets its own block. That holds even when an earlier result in the same turn reported the same state. So the `list_tabs` result has a block although nothing changed since the click, and the `switch_tab` result has another.